**A 0.7 cutoff for high-confidence cell type labels**

A `prediction_score` of 0.7 divides query cells into two groups after scANVI label transfer: a score at or above 0.7 places a cell in `high_conf`, and anything lower places it in `low_conf`. The code then reports how many cells fall in each group and what share of the query they make up.

```python
confidence_threshold = 0.7
high_conf = adata_query[adata_query.obs['prediction_score'] >= confidence_threshold].copy()
low_conf = adata_query[adata_query.obs['prediction_score'] < confidence_threshold].copy()
```

This is the confidence filtering example from the label transfer reference of the scvi-tools skill, in the bio-research plugin of Anthropic's knowledge-work-plugins repository.